Non-streaming summaries are a property of two models on the Claude API: Claude Opus 5.6 (`claude-opus-5-6`) and Claude Sonnet 5.6 (`claude-sonnet-5-6`). A summary is the condensed text that a `thinking` block holds in place of raw reasoning when `display` is `"summarized"`. On these two models, a block's summary shows up only after the reasoning in that block has finished. The timing applies block by block, and nothing in the request can make the summary stream during the thinking.